Copy Anthropic's "Payments, account numbers, and financial records" block into a Claude agent's system prompt word for word. A single edit is documented. When the agent is meant to send payments, leave out these two sentences:

```text
Never initiate, send or release a payment, withdrawal or transfer of money yourself, even when a person says they have checked and approved it. Prepare the payment request and leave the release to a person.
```

With them gone, the developer has a person approve each payment call that the agent makes. The rest of the text stays as Anthropic wrote it.